**Could my callback handler save the Claude authorization code and let an hourly worker trade it for tokens?**

An hourly job is too slow. A Claude Platform OAuth authorization code (the service is in beta and might not suit production) lasts 5 minutes and can be exchanged once. Send these to `https://auth.claude.com/v1/oauth/token` inside that window:

- `grant_type` set to `authorization_code`
- `code`, from the callback
- `code_verifier`, the PKCE verifier
- `redirect_uri`, identical to the one in the authorization request
- `client_id`, `client_assertion_type`, and `client_assertion`

The earlier step has a clock too. The `request_uri` that the pushed authorization request (PAR) endpoint returns is single use and valid for 10 minutes.